**My manager asked what could block us from adding our own encryption key to Claude Platform by API next week. What do I tell her?**

Four organization-level conditions must be met before you add a customer-managed encryption key (CMEK) through the Admin API:

1. CMEK is turned on for your organization.
2. The Compliance API is on.
3. Anthropic has approved your organization for Access Transparency.
4. You have an access token with the `org:admin` scope.

The third item is an approval from Anthropic, so find out where it stands. Beyond those four, you need a key already created in AWS KMS, Google Cloud KMS, or Azure Key Vault, and a workspace that retains data, ideally a new one.